**Q: I'm in `bypassPermissions` and Claude Code still prompts for a tool I once put under an ask rule. Bug?**

That is intended. No Claude Code permission mode, `bypassPermissions` included, auto-approves a tool matched by an explicit ask rule, which is a permission rule that calls for a prompt. There are exceptions, such as a bare `Bash` ask rule where the sandbox's auto-allow replaces the prompt.

The same holds for connector tools that your organization set to `ask`: no mode auto-approves them in sessions where that setting reaches Claude Code.

Switching modes therefore won't remove these prompts. A `PermissionRequest` hook or a mod can approve some, though not all, of the actions that no mode auto-approves.